**Q: How does a GitHub workflow running the Claude Code GitHub Action prove who it is to Google Cloud's Agent Platform, and how little permission can I give it?**

It uses Workload Identity Federation, and a single permission is enough. In a Google Cloud project dedicated to Claude Code, create a Workload Identity Pool with a GitHub OpenID Connect (OIDC) provider whose issuer is `https://token.actions.githubusercontent.com`. Add an attribute condition that limits the pool to your repository. Then create a dedicated service account with a custom role that has only the `aiplatform.endpoints.predict` permission, and allow the pool to impersonate that account. Two values go into repository secrets: the provider's full resource name as `GCP_WORKLOAD_IDENTITY_PROVIDER`, and the service account's email address as `GCP_SERVICE_ACCOUNT`.